**Q: What happens in the console when I register my Claude Tag gateway's address? Can the test be skipped, and does skipping change which addresses it accepts?**

After you register the gateway's audience address, the Claude Tag console runs a connection check. An admin can skip that check, but only with a recorded reason. Skipping does not loosen the address rules. As the `claude-tag-wif-gateway-sample` README explains, the console accepts only one address form whether or not the check runs: `https://` plus the host name in lowercase, on the standard port, with no path, query string or trailing slash, such as `https://gateway.example.com`.